Fetching the bootstrap configuration without a per-user sign-in became possible for third-party (3P) Claude Desktop deployments in v1.32885.1, released 2026-08-18. Two conditions had to hold: the deployment had no `bootstrapOidc` provider configured, and it supplied headers for the fetch. If a bearer from a per-user sign-in existed as well, that bearer took precedence on `Authorization`. The settings that supplied those headers were `bootstrapHeaders`, a static set, and `bootstrapHeadersHelper`, the path of an executable that prints them as JSON.